The re-check step of Access Transparency log verification (beta, Compliance API) tests events that you read again. Each must be served with the index and the leaf bytes it had when you verified it, where the index is its position in the log and the leaf is its canonical entry. An event that had an index may never lose it. For as long as you are enrolled, no event may newly show up without an index. Events served with no index on your first run are treated as your pre-log history.